**Is Drata available for Claude, and where would I find it?**

Yes. Drata is listed as a plugin in the Claude marketplace, at claude.com/marketplace/plugins/drata. The listing carries the tagline "Agentic Trust Management on demand." It also has an "Add to Claude" link, which opens in a new tab and is how you add the plugin from that page. According to the listing, Drata's MCP server allows automating all aspects of GRC directly inside the Drata platform. The page goes on to name the plugin's tools, such as `Drata_createControl`, `Drata_listPolicies` and `Drata_getVendor`.